A refused save and a required update are the two outcomes when an agent's web configuration doesn't fit its self-hosted Claude Managed Agents server. Try to save an agent that lists a domain outside the allowed ones, and the server turns it down. Find an already saved agent in the same position, and it needs updating before any session is started with it. Both cases trace back to the server-wide `web_tools` limits: `web_tools.allowed_domains`, `web_tools.blocked_domains` and `web_tools.max_content_tokens`.